**Q: Our Claude agent delegates to subagents. When tuning for latency, do they just inherit whatever model we pick for the main one, and do they get their own cost limit?**

Neither is how a measured latency search handles it. Where a task runs subagents, their model and effort are a separate axis. Search it the same way as the main model's: lay out the models your account can call and the effort levels each accepts, then compare the options on your eval.

The cost limit per task, meaning the most you have agreed to pay for one task, applies to the whole configuration. The main model and its subagents are counted together against that one limit.